Rhea runs support for a small furniture shop and wants Claude to turn customer emails into one-line summaries. Her prompt has grown to three paragraphs of rules, and the replies still wander in tone and length.

The fix is to put samples in the prompt: a customer email paired with the summary she would want for it. Giving Claude sample input/output pairs to guide its responses is called one-shot prompting (one pair) or multi-shot prompting (several pairs), and it is among the most effective prompt engineering techniques. Rhea adds a pair ahead of the new email:

```
Here is an example input with an ideal response.
<sample_input>
The table arrived with one leg cracked. Can you send another?
</sample_input>
<ideal_output>
Damaged item: cracked table leg, replacement requested.
</ideal_output>
```